An automation script at a cinema-listings site regenerates credentials whenever a version number changes. Its author wants to add the link between Claude and the showtimes server to that script, ahead of the next upgrade.

That link is an MCP tunnel in Claude Enterprise. It runs release 3.0.0 or later, and its page in **Organization settings > Tunnels** still shows a **Beta token**. For a tunnel in that state, the script would cause an outage: rotating the Beta token disconnects the tunnel clients that use it.

The author should leave this tunnel out of the rotation logic and upgrade with the Beta token unchanged. The upgrade follows the regular new-release steps, which are to verify the release, rebuild any custom-built images, prepare the release, apply the change and test with a tool call.